A sales representative at a software reseller has a spreadsheet of prospects and one important contact she wants to approach separately. She would like links to send out, both singly and for the whole list, and she wants to know whether the plugin her team is considering handles sending outward as well as drawing people in.

Productised carries the tagline "AI-Powered Inbound for Claude" in the Claude marketplace, and its tool list also includes three outbound tools: `enable_outbound_personalisation`, `generate_outbound_url` and `generate_outbound_urls_from_csv`.

The names map onto her situation. `generate_outbound_url` is singular, which fits the one contact. `generate_outbound_urls_from_csv` is plural and names CSV, the comma-separated file format, which fits a prospect list saved that way. `enable_outbound_personalisation` is the tool named for switching on personalisation, and its identifier uses the British spelling with an "s".